**What runs when you type `/skill-name` in Claude Code**

Typing a slash and a skill's name in Claude Code invokes that skill, and by default Claude can also invoke it when the task matches. Behind the name is a folder, not a single file: it has a `SKILL.md` and may carry supporting files alongside. For a project, these folders are kept in the `.claude/skills/` directory.